**Q: The AI policy Claude drafted for our nonprofit mentions HIPAA, so we're legally covered and the board can vote, right?**

Not yet. An AI policy drafted by Claude addresses common considerations, HIPAA for health information being one, but legal compliance varies significantly by location. Two steps should come before the vote. First, ask Claude to research the regulations for your own state or country, with a prompt such as:

"What AI-related regulations apply to nonprofits in [your state/region]?"

Replace the bracketed text with your location. Second, have legal counsel review the policy to confirm that it satisfies your jurisdiction's requirements. That review should take place before board adoption.